A Model Context Protocol (MCP) server can show as connected in Claude Code and still provide nothing to call. Selecting it in the `/mcp` panel reveals its tool list, and if that list is empty, the usual reason is an absent environment variable that the server requires, for instance an API key. Look up the needed variables in the server's own documentation. There are two places to supply them: the `env` field of the server's `.mcp.json` entry, or the `--env KEY=value` flag on `claude mcp add`.